**So with the Civitatis plugin the whole booking gets finished right there in Claude, correct?**

Not quite: the last step takes place on civitatis.com. With the Civitatis plugin from the Claude marketplace, you pick a session of the tour or activity you want and add it to your cart. The plugin then gives you a secure checkout link, and you follow that link to complete the booking on civitatis.com. Searching, viewing details, checking availability and filling the cart are handled through the plugin, whose tools include one named `add-to-cart`, while the booking is finalized on the Civitatis website through that checkout link.